An exit code of 0 can accompany a spreadsheet that still has formula errors, since the status `errors_found` also exits that way. A non-zero exit signals something different: no recalculation happened, and the JSON carries an `error` key instead of a `status`. Judging the workbook therefore means reading the JSON and not the exit code. This behavior belongs to `recalc.py`, the script Anthropic's xlsx skill in the anthropics/skills repository uses to recalculate formulas.